Software engineering accounted for almost half of the agent tool calls that Anthropic analyzed earlier in 2026, while finance, sales and customer service were each only a few percent. The analysis covered nearly a million tool calls that agents made on Anthropic's public API. Anthropic cites the result, as a sign of how infrastructure gaps show up in the types of agents that get built, in its December 14, 2026 article "Don't let infrastructure slow down your agent build."